When an `mcpdo` command in MCP Inspector v2 needs to talk to the background connection daemon, it uses no TCP port, so nothing off the machine can reach the daemon. On macOS and Linux the command connects to a Unix socket in the daemon directory, restricted to mode `0600`. That file is `mcpdod.sock`. Windows has no such file; the endpoint there is a named pipe, `\\.\pipe\mcp-conn-<hash>`, derived from the daemon directory.